Artifacts in Claude Code have availability requirements beyond a claude.ai login. These include the plan, the model provider, and organization policy. The error `Artifacts need a claude.ai login` concerns the login requirement, which you meet by running `/login` and selecting **Claude account with subscription**. The other requirements still apply once that sign-in is complete.